OIDC discovery is the recommended way for a Claude API federation issuer to find the keys that sign its tokens. The alternative, inline keys in the issuer's `jwks` attribute, should be avoided, as those keys rotate only when the Terraform configuration changes. This GitHub Actions issuer, written for Anthropic's Terraform provider, sets no inline keys and gets its signing keys through discovery:

```hcl
resource "anthropic_federation_issuer" "github" {
  name       = "github-actions"
  issuer_url = "https://token.actions.githubusercontent.com"
}
```